Before a host can poll a self-hosted Claude Managed Agents environment for sessions, the environment must exist and the host must hold its key. `ant apply .` creates the environment and agent, and `cp .env.example .env` provides the file for the key. That key is minted in the Console under Environments, then the environment, then Keys, and stored as `ANTHROPIC_ENVIRONMENT_KEY`. These steps happen once. Afterward `./start.sh` builds the image and stays running as the poller, completing manual setup of the claude-quickstarts OpenShell demo.